**`image` as an add-on to browser member results**

An `image` block can accompany the result of any browser use tool (`browser_toolset_20260801`) member except the tab-management ones: `new_tab`, `list_tabs`, `switch_tab`, and `close_tab`. It's typically a screenshot taken after the action, which gives Claude the outcome without a separate `screenshot` call. The set of permitted content is closed: a member's `tool_result` may hold `text`, `image`, and `browser_state` blocks and nothing else.